### A structured output class that passes `fromArray()` but fails at schema building

A PHP structured output class can get through `fromArray()` without an exception and still throw when its schema is built. As of Anthropic PHP SDK 1.21.0, released 2026-12-14, that mismatch could occur on a `StructuredOutputModel` property holding a non-array value. Schema building from the class kept throwing on bad attribute arguments, while `fromArray()` had stopped throwing for such properties. The attribute to check in this situation is `#[Constrained]`, whose invalid arguments cause the exception.